# Reading a refusal: 400, 403, an error result or missing results

A Claude Managed Agents (beta) cloud environment with `limited` networking allows its sandbox only the hosts you permit. It turns things down in several distinct ways, and the form of the refusal shows which setting to change.

| Symptom | Where it appears | Cause |
| --- | --- | --- |
| 400 error | The API request that creates the environment | `packages` is set but `allow_package_managers` is not `true` |
| 403 naming a host | A sandbox request on port 80 or 443 | That host is not allowed |
| Error result | A `web_fetch` call | `allowed_hosts` does not match the URL's host |
| Results left out | A `web_search` call | Those results come from unmatched hosts |

The 400 goes away once the flag accompanies the package lists, as in this Python SDK call:

```python
environment = client.beta.environments.create(
    name="data-analysis",
    config={
        "type": "cloud",
        "packages": {
            "pip": ["pandas", "numpy", "scikit-learn"],
            "npm": ["express"],
        },
        "networking": {"type": "limited", "allow_package_managers": True},
    },
)
```

For the 403, the response identifies the blocked host, which tells you what `allowed_hosts` lacks.

The last two rows surprise people because `web_search` and `web_fetch` run on Anthropic's servers, not in the sandbox. `allowed_hosts` governs them all the same. The environment above lists no hosts, so neither tool returns a page or a search result there. `allow_package_managers` does not help, and `allow_mcp_servers` would not either, since those flags add no hosts for the web tools. Adding a host to `allowed_hosts` fixes the tool call, and it also opens that host to the sandbox.